A browser can block audio autoplay, and a person can talk while muted. The Zoom Video SDK for Web signals both situations with payload-free events, `auto-play-audio-failed` for the blocked autoplay and `speaking-while-muted` for the detected speech. Changes in the local audio level do come with data, a number in the `level` field, and the event that carries it is `current-audio-level-change`.

```typescript
client.on('auto-play-audio-failed', () => {});
client.on('speaking-while-muted', () => {});
client.on('current-audio-level-change', (payload: {
  level: number;
}) => {});
```